"Fast Routing Questions (Ask First)" is the opening list in the forum-questions checklist of the Zoom plugin's rest-api skill, in Anthropic's knowledge-work-plugins repository. Three of its questions frame a Zoom REST API problem. The first is the app type: Server-to-Server OAuth, or User OAuth (authorization_code / PKCE). The second is the target endpoints: meetings, webinars, recordings, users, reports or team chat. The third asks "Who are you acting as", meaning account-level automation or per-user actions.